**Replaying a conversation in a new message thread**

Replaying a conversation is the workaround for replacing an async tool result on a Claude API message thread. On a thread, a later request has no means of changing an earlier message, so a block such as a first running result or a progress update can't be overwritten in place. The application makes the replacement in its own copy of the conversation. It then replays that edited conversation in a new thread.